# How to route Claude API 403, 413 and context-window errors in a chat application

A chat application that resends history and accepts image uploads will meet several non-retryable Claude API errors. None of them should go into an automatic retry loop. Give each its own branch instead.

**Step 1: Handle 403 `permission_error` as an access matter.** One cause is that the credential's organization or workspace lacks permission for the operation. Send this to whoever administers the account, who should check the organization's access and the workspace settings in the Console.

**Step 2: Keep the 403 message intact in your logs.** A 403 can also occur for a model that your organization is otherwise able to use, when an access requirement such as identity verification or a region restriction blocks the call. The message carries the instructions, so replacing it with a generic "forbidden" string discards the fix.

**Step 3: Shrink the input on 413 `request_too_large`.** This status means that the request body is beyond the maximum size or that the image data is too large. Three remedies are available, and the right one depends on what is in the request:

- Truncate the conversation history.
- Compress or resize the images.
- Split large documents into chunks.

**Step 4: Add a separate branch for context-window overflow.** When the input is longer than the model's context window, the API does not send a 413. It sends a 400 `invalid_request_error` whose message is `prompt is too long`. Because many unrelated mistakes share that status and type, check the message text to identify this case.